Epiq AI is a plugin listed in the Claude marketplace at claude.com/marketplace/plugins/epiq-ai. Its listing says that it accelerates fact research in legal and compliance matters in Epiq AI. The stated method is to surface Epiq AI™ project and matter information directly in Claude, so that this information is available to a person doing the research from within Claude.